An on-call engineer at a travel-booking site is writing a runbook. When the support chatbot slows down, whoever is on duty should be able to paste one command and see which caps were set specifically for the chatbot's Claude workspace. The company uses Claude Platform on AWS.

List Workspace Rate Limits, an endpoint in the Claude API's beta reference, answers that question. The complete curl command on AWS is:

```bash
curl https://aws-external-anthropic.$AWS_REGION.api.aws/v1/organizations/workspaces/$WORKSPACE_ID/rate_limits \
    -H 'anthropic-version: 2026-10-21' \
    --aws-sigv4 "aws:amz:$AWS_REGION:aws-external-anthropic" \
    --user "$AWS_ACCESS_KEY_ID:$AWS_SECRET_ACCESS_KEY" \
    -H "x-amz-security-token: $AWS_SESSION_TOKEN" \
    -H "anthropic-workspace-id: $ANTHROPIC_AWS_WORKSPACE_ID"
```

The runbook lists six variables to set first: `AWS_REGION`, `WORKSPACE_ID`, `AWS_ACCESS_KEY_ID`, `AWS_SECRET_ACCESS_KEY`, `AWS_SESSION_TOKEN` and `ANTHROPIC_AWS_WORKSPACE_ID`. The `--aws-sigv4` and `--user` options sign the request with AWS SigV4. As written, the command returns only groups and limiter types that have a workspace-level override; the query parameter `include_inherited=true` adds values inherited from the organization.